**We have a workbook with years of house style and formulas in it. What does Anthropic's xlsx skill instruct Claude to do when asked to update something like that?**

For an existing file, the xlsx skill (part of the anthropics/skills repository) tells Claude to match the file's conventions exactly, and it says those conventions override every guideline in the skill itself. The first step is to find the designated input cells, meaning the ones intended to receive values. A distinct font color, fill or shading marks them. Claude is to write only in those cells and to leave every existing formula untouched.